**More requests paid for than results scored**

An eval of a Claude API application scores 200 rows, while the bill reflects noticeably more requests because transient errors were retried. That gap between attempts run and attempts scored should be visible in the results themselves. The retries also need to be separable so that they stay out of latency numbers. Both needs are met by recording the attempt count on every row.